Output written to a read-denied `build/` directory on Linux vanishes when the sandboxed command exits, even though the writes succeed. Anthropic Sandbox Runtime (srt) covers such a directory with a single tmpfs, a temporary filesystem that appears empty and writable and also hides files the host adds later. This applies to a directory listed literally in `denyRead` and to one matched by a pattern ending in `/**`, such as `**/build/**`, provided it holds at least one entry at wrap time. An empty matched directory is left unmounted; a matched symlink to a directory always has its target mounted.